Two of the IAM roles beside a photo-tagging service's S3 bucket seem to have delete rights, and an engineer can't tell whether they overlap. In the Terraform setup for Enterprise Frontier Safeguards (EFS) on Claude Platform, they do different things to retained data.

The media-erasure role is the retained-data role that permanently deletes object versions. It lists `media/` and removes versions under it, and does nothing else. The maintenance role reaches more folders but deletes more gently: it can soft-delete objects under `slab/`, `media/` and `slab-manifest/`, and it never removes an object version.

When mapping these permissions, the engineer should count two locations. Every grant and rule for retained data holds under the `safeguards-data/` prefix as well as at the top of the bucket, so the `media/` rule covers the same folder beneath `safeguards-data/`.